Queries are slow in the log store of a grocery demand-forecasting firm, and the data engineer has to pick which columns to extract and index so that alerts on Claude security sign-offs run quickly.

The list is short for Claude Platform's sample Security posture rules. All five attestation rules (an attestation is a sign-off on a security control) read a single Compliance API Activity Feed activity type, `org_security_control_attestation_updated`. Besides `type`, their queries use these fields:

- `status` for accepted risks and controls attested as Failed
- `action` for attestations that ended automatically (`lapsed`)
- `actor.type` to tell people from automatic changes
- `actor.user_id` for the allowlist and burst rules
- `organization_uuid`, `id` and `created_at` for grouping and counting bursts

The engineer also keeps the time that each activity was stored, called `stored_at` in the samples, because rules select their time range by it.